A new backend team at Marcus's logistics company asks him to let Claude work on their routing service's code. The team's channels already share a Claude Tag bundle, a set of access that applies to chosen Slack places, so Marcus only needs to put the GitHub repository into it.

He opens the bundle from the **Bundles** tab under **Claude's access** in **Organization settings > Claude Tag**. Under **What's in it**, he clicks **Add** and chooses **Repository**. His company has two GitHub accounts linked, so the dialog has him pick the **GitHub account** first; that choice applies when more than one is linked. He searches for the routing repository, selects it, and clicks **Add**.

If no GitHub account had been linked yet, the dialog would read "Connect a GitHub account to your organization first."